**Q: I'm building an MCP client and want it to work with my company's centrally managed access setup. How does the client signal that it supports this?**

The feature is MCP's Enterprise-Managed Authorization extension, which lets an organization control MCP server access through its identity provider. A client that supports it must declare so in its per-request capabilities. Put the extension identifier, with an empty object as its value, inside `extensions` under the `io.modelcontextprotocol/clientCapabilities` key of `params._meta`:

```jsonc
{
  "jsonrpc": "2.0",
  "id": 1,
  "method": "...",
  "params": {
    // Other fields...
    "_meta": {
      // Other fields...
      "io.modelcontextprotocol/clientCapabilities": {
        "extensions": {
          "io.modelcontextprotocol/enterprise-managed-authorization": {},
        },
      },
    },
  },
}
```

The key must read exactly `io.modelcontextprotocol/enterprise-managed-authorization`.